An engineer is moving a warehouse troubleshooting assistant from the Messages API to Managed Agents on Claude Platform. The old version fetched conveyor maintenance notes first and placed them, labelled with source and title, beside the technician's question. His plan is to do the same inside a `user.message` event.

That placement doesn't carry over. The labelled notes are `search_result` blocks, the content type that packages retrieved text with its origin. Managed Agents takes these blocks only as part of a tool result, and a `user.message` event is not a valid home for them.

The fix is to turn the lookup into a custom tool. When the agent calls it, the application fetches the notes and returns the `search_result` blocks in a tool result such as a `user.custom_tool_result` event. Every block he returns there needs a `citations` field with `enabled` set to `true`.